Undoing an attachment on a Claude Managed Agents (beta) session is done by resource ID rather than by the ID of the uploaded file. Each attached resource has an identifier of the form `sesrsc_01ABC...`, which the Anthropic Go SDK exposes as `resource.ID` after `client.Beta.Sessions.Resources.Add`. Keeping that value lets the program detach later with `client.Beta.Sessions.Resources.Delete`, supplying the session through `SessionID`.

```go
resourceID := resource.ID // sesrsc_..., saved when the file was added

_, err = client.Beta.Sessions.Resources.Delete(ctx, resourceID,
    anthropic.BetaSessionResourceDeleteParams{SessionID: session.ID})
if err != nil {
    panic(err)
}
```